A network analyst watches outbound logs for a third-party (3P) Claude Desktop rollout whose gateway authenticates with an API key header. After the late September 2026 update, background requests from coding sessions to `api.anthropic.com` drop away, and she wants to confirm that nothing failed.

The drop is intended. Claude Desktop v2.9939.2 (2026-09-24) changed Code and Cowork sessions on a gateway configured with `inferenceGatewayAuthScheme: "x-api-key"` to send no nonessential Claude Code traffic to `api.anthropic.com`. That traffic covers usage telemetry, error reports, and release-note and registry fetches. The sessions behave as they do when `disableNonessentialTelemetry` is `true`. The change was tied to the `"x-api-key"` scheme; on a gateway with another scheme, setting `disableNonessentialTelemetry` to `true` stops the same traffic.